OpenRush gives Claude access to ranking data, according to the plugin's Claude marketplace listing. Once the two are connected, Claude can pull real ranking data from two places: live Google SERPs (search engine results pages) and a full search index. The listing adds that Claude can find the user's competitors and keyword gaps and can audit a site for issues.